**Q: I'm new to Claude Code. Yesterday I gave it access to a sibling folder by typing `/add-dir` partway through the conversation. How do I get that folder back when I pick the conversation up again?**

Name the folder on the command line with the `--add-dir` flag when you resume. Claude Code doesn't restore added directories on `claude --continue` or `claude --resume`, whether you added them with `--add-dir` at launch or with the `/add-dir` command mid-session. For a folder called `../shared`, run:

```bash
claude --continue --add-dir ../shared
```

Skip the flag only for background sessions in two situations: when you reopen one that is still running, and when you resume a stopped one by full session ID with `--bg`. Launch flags aren't repeated there.